An API request made in one Workspace cannot reach a Message Batch that was created in another. Only requests from the originating Workspace, or Console users permitted to view that Workspace's batches, can access it. For tighter control, Console downloads of batch results can be switched off per workspace or at the organization level. The boundary behind this behavior in the Message Batches API is called Workspace isolation.